**Changing how a published skill or plugin is offered**

A published item in a Claude Team or Enterprise organization can be offered in four ways: Required, Installed by default, Available to install, or Not available. These values belong to the Default access setting, while "Group access…" handles access for particular groups. Both are reached from the same place as an item's version history, its details and files, and a copyable link for users. That place is the menu button at the end of the item's row on the "Inventory" tab in Organization settings > Plugins & skills.